**The coefficients 298, 409, 100, 208 and 516**

Five integer coefficients turn a Zoom YUV pixel into color. With C = Y − 16, D = U − 128 and E = V − 128, red is (298·C + 409·E + 128) >> 8, green is (298·C − 100·D − 208·E + 128) >> 8, and blue is (298·C + 516·D + 128) >> 8. Every channel is then held within 0–255:

```cpp
R = std::max(0, std::min(255, R));
G = std::max(0, std::min(255, G));
B = std::max(0, std::min(255, B));
```

The Zoom plugin's Linux Video SDK guide in Anthropic's knowledge-work-plugins repository labels this conversion ITU-R BT.601.